Being signed in to claude.ai doesn't guarantee that voice dictation works in Claude Code. An `ANTHROPIC_API_KEY`, an `ANTHROPIC_AUTH_TOKEN`, an `apiKeyHelper` setting, or a third-party provider outranks that sign-in whenever it is in use, and dictation requires the claude.ai account to be the active one. The remedy is to remove the competing credential and restart Claude Code; with no claude.ai sign-in at all, `/login` supplies one. The messages that point to this situation are `/voice isn't available with <provider>` and `/voice needs a Claude subscription`, both concerning the `/voice` command.